While setting up Claude Code for a map-rendering project, a developer finds code.claude.com/docs/en/zero-data-retention and starts listing the features it says are disabled. His team runs Claude Code with pay-as-you-go API keys from a Commercial organization, and he expects the list to describe their situation.

That Claude Code documentation is written for other customers. It applies to Claude Enterprise organizations only and gives the full details of ZDR for Claude Code on Claude Enterprise, including disabled features and how to request enablement. ZDR means zero data retention, and Claude Code can get it through two separate offerings.

His team's offering would be the Legacy ZDR arrangement for the Claude API, which that documentation does not describe. To learn whether his organization has Legacy ZDR, he checks the contract terms or contacts the Anthropic account representative.